**Lesson: How Two Consistency Prompts for Claude Are Laid Out**

Anthropic illustrates output consistency with a market-intelligence prompt and an IT support prompt. Both place their input material in XML tags, and each ends with a different kind of request.

**The market-intelligence layout.** This prompt constrains Claude with an example, meaning a sample of the desired output. It states the role and task, wraps the input as `<data>{{DATA}}</data>`, writes "Output following this example format:", shows a sample structure, and asks for that format to be applied to real items. The outline of the sample is shown here with its placeholder text omitted:

```text
<competitor>
  <name>...</name>
  <overview>...</overview>
  <swot>
    <strengths>...</strengths>
    <weaknesses>...</weaknesses>
    <opportunities>...</opportunities>
    <threats>...</threats>
  </swot>
  <strategy>...</strategy>
</competitor>
```

The final line reads "Now, analyze AcmeGiant and AcmeDataCo using this format." A single template governs both companies, and the sample reply repeats its structure once per competitor.

**The IT support layout.** This prompt uses retrieval, which grounds responses in a fixed information set. The knowledge base is one `<kb>` block of `<entry>` elements, each with three children:

```text
<entry>
  <id>2</id>
  <title>Connect to VPN</title>
  <content>1. Install GlobalProtect from software center
2. Open GlobalProtect, enter "vpn.ourcompany.com"
3. Use AD credentials to log in</content>
</entry>
```

After the entries comes the rule "When helping users, always check the knowledge base first." The closing request is a comprehension check: Claude is asked to write some test questions for itself and answer them using the knowledge base, to make sure it understands how to use the entries properly.

**Exercise.** Draft a prompt for each layout using material from a library. For the first, write one `<book>` template and request two titles. For the second, write a `<kb>` of lending procedures and finish with the self-test request.